Subscribers to a meal-kit service type "swap in something like what I had before," then wait. The logs show Claude reading the customer profile, stopping to reason, looking up past orders, reasoning again, and finally checking inventory.

This is how standard tool use on the Claude API works. Every call is a separate round trip: Claude calls the tool, the result lands in its context, Claude reasons about it, and then it makes the next call. Profile, orders and inventory add up to three round trips. Each one adds latency and tokens, and most of the intermediate data is never needed again.

Programmatic tool calling addresses that cost. Claude composes the three calls into one script that runs in the code execution container. The results flow to the script, and only its final output returns to Claude.